**Our team wants to commit `isolatePeerMachines` to the repo. Does the checked-in value bind everyone, in both directions?**

It works in one direction only, and it isn't final. In Claude Code, `isolatePeerMachines` makes you approve Claude's cross-session messages before they go to a session beyond your machine. A checked-in `.claude/settings.json` is able to switch that requirement on:

```json
{
  "isolatePeerMachines": true
}
```

The same file cannot switch the requirement off. The `true` you commit also has limits: someone who starts Claude Code with the `--settings` flag, or who has another settings source with higher precedence, can override it. Treat the project file as a way to enable approval for the team, and expect that higher-precedence sources may still win.